Teams with an established way of storing eval results can keep it and still use the comparison script in Anthropic's single-agent-loop-kit. What they add is a small adapter that outputs rows in the form the kit expects, as the skill's Baseline step describes. The fields the adapter has to supply are listed by the script itself through `python3 <skill folder>/scripts/compare.py --help`.